**Our service still runs on Python 3.9. I assume Anthropic's Python SDK 1.0 will be fine on that?**

No. Version 1.0 of Anthropic's Python SDK requires Python 3.10 or later, so a 3.9 interpreter falls below the minimum. You would need to move the service to 3.10 or a newer version before adopting the 1.0 release. The Python requirement is only one of several changes in what Anthropic calls a breaking release, so it makes sense to review the others in the migration guide while you are planning the interpreter upgrade.